The solstone connector links Claude to a user's journal on solstone, a personal journal platform. Its marketplace listing names three things Claude can do from that journal: look someone up before the user meets them, catch up on a project, and find what was said in a conversation. Each of these draws on what the user's solstone journal holds.